**Counting the projects: an ownership exercise for the EFS data controls API**

*Problem.* An engineering group plans to use Enterprise Frontier Safeguards (EFS), a beta feature, on Google Cloud's Agent Platform. Project A sends requests to Claude. Project B holds the Cloud Storage bucket. Project C holds a Cloud KMS key. For which projects must the group prove ownership, and what else is needed before EFS uses the bucket?

*Ownership.* All three need proof. The requirement covers every project that sends requests and every project that holds a key or a bucket. Cloud KMS keys are optional, so a group that sets no key would have only projects A and B to prove.

*Other prerequisites.* The bucket and key are set with the data controls API, which is in beta and is called on the Claude API. Agent Platform is not where this call goes. The group therefore needs a Claude Console organization, and that organization must be one that no cloud provider manages. Anthropic also has to approve the setting of keys and buckets.

*After the call.* A configured bucket sits unused by EFS until the group opts the project in. Setting the bucket and opting in are two separate actions, in that order.

*Where the instructions are.* The Anthropic account team provides a setup guide with the full steps, which include how to satisfy these prerequisites and how to opt in. Supported models and enrollment steps appear in Google's EFS documentation.